**Q: New here. How do I actually get Claude on Android to analyze my fitness data?**

Start by asking a question, such as "How active have I been this week?" or "Show me my sleep trends." If you haven't granted access yet, Claude for Android requests it through Health Connect, Android's central platform for health and fitness data. Review the permission prompt and select the data types you want to share. Claude then analyzes your data and gives you insights, often with charts that show trends.

You need a Pro, Max or Ultra plan, Android 14 or later, and to be in the US; the feature is in beta. Claude is not a medical device and cannot provide medical guidance, so always consult a licensed professional.